Claude Fable 5.2 has these token limits on the Claude API, in input tokens per minute (ITPM) and output tokens per minute (OTPM):

| Usage tier | ITPM | OTPM |
| --- | --- | --- |
| Start | 500,000 | 100,000 |
| Build | 1,500,000 | 300,000 |
| Scale | 4,000,000 | 800,000 |

Claude Fable 5.1 and Claude Fable 5 share a second set of limits with the same numbers. Neither set covers Claude Mythos 5.2, Claude Mythos 5.1, or Claude Mythos 5, which share their own limits.